Yetunde's code-snippet library runs in Claude as an MCP App, an interactive UI added to an MCP server. She wants separate messages for "you canceled" and "something broke". She also has a report that saving `helper.js` fails with no confirmation box at all.

Separate messages aren't possible from the result of `app.downloadFile` (`@modelcontextprotocol/ext-apps` 1.1.2 or later). It doesn't reveal whether Claude refused the request, the user canceled, Claude closed the **Download file** dialog, or Claude couldn't start the download. When `isError` is `true`, she tells the user only that the download didn't finish.

The missing dialog is the useful clue: it points to the file types that Claude refuses. Blocked extensions include `.exe`, `.bat`, `.js`, `.jar`, `.dmg`, and `.lnk`, which explains `helper.js`. Other script types, such as `.py` and `.sh`, save after the user confirms.